**Ledger: a cached Claude Haiku 5.5 conversation crosses 100,000 tokens**

Claude Haiku 5.5 is priced by prompt length, with separate rates for prompts up to 100,000 tokens and for prompts over that size. This ledger tracks input costs for a Messages API chat with automatic prompt caching, turned on by a top-level `"cache_control": {"type": "ephemeral"}`. The token counts are illustrative, each call starts within the 5-minute cache lifetime, and User(n) and Asst(n) number the turns.

| Request ends at | Read from cache | Written to cache | Prompt length |
| --- | --- | --- | --- |
| User(2) | nothing | everything: 92,000 | 92,000 |
| User(3) | System through User(2): 92,000 | Asst(2) + User(3): 6,000 | 98,000 |
| User(4) | System through User(3): 98,000 | Asst(3) + User(4): 5,000 | 103,000 |

The first two requests fall in the lower tier, where writes cost $0.125 and reads cost $0.01 per million tokens. Request one costs $0.0115. Request two costs $0.00092 for reads and $0.00075 for writes.

Request three adds only 5,000 new tokens, yet it lands in the upper tier. On a model priced this way, tokens read from cache and tokens written to cache both count toward prompt length, so the total is 103,000. Reads at $0.05 per million come to $0.0049, and writes at $0.625 per million come to $0.003125.

In either tier, Claude Haiku 5.5 reads at the standard 0.1x of base input. Reusing this ledger for another model requires checking that factor. It is 0.05x on Claude Opus 5.6, Opus 5.5, Sonnet 5.6 and Sonnet 5.5, and 0.025x on Claude Fable 5.2, Mythos 5.2, Fable 5.1 and Mythos 5.1. Every other model uses 0.1x.